A systems integrator watching a quoting session sees a script run before any customer document is read, and wants to know what it does and where it runs from.

The `rfq-to-quote` skill in the Claude for Manufacturing plugin tells Claude to find the plant setup first. The command is run from the task's own folder, and Claude is told never to `cd` into the plugin:

```
python3 -I <this skill's folder>/../../shared/scripts/plant_setup.py find
```

Here `<this skill's folder>` stands for the folder of the `rfq-to-quote` skill. After the command, Claude does its `setup_page_first` step, then reads the profile at `profile_path` and any rate at `rates_path`, following `../../shared/replies.md`. The setup matters to later steps because some inputs are plant configuration, such as `### Machining data` in the `## Plant context` block.